Hundreds of system prompt iterations, by his own estimate, is what Jared Sires of Anthropic went through to get email drafts in his voice. The problem he was correcting was that Claude's initial output ran longer than his writing and leaned more on hedging phrases. He kept revising the prompt until the style matched. Anthropic's June 5, 2026 profile reports this, without specifying a Claude model version, as part of how he developed CLAFTS, his Gmail application whose name is short for Claude Drafts.